Before recommending a Claude plugin to her support team, Noor wants to know whether the release they would use was checked for security problems and how it came out. So far she has relied on a colleague's recollection.

The Compliance API activity feed logs a `claude_plugin_security_scan_completed` activity when a security scan of a plugin completes and produces a verdict.

```
GET /v1/compliance/activities?activity_types[]=claude_plugin_security_scan_completed
```

Each record has a `scan_id`, which identifies the scan, and a `verdict` of `pass`, `warn`, `fail`, `unknown` or `unspecified`. With five possible values, a check that treats everything other than `fail` as a pass would be wrong. The scanned plugin is described by `plugin_id`, `plugin_name` and `plugin_version`, all optional and nullable. Noor compares `plugin_version`, when present, with the release she has in mind.